Priya opened a pull request late on a Thursday with red checks everywhere. Some failures come from lint rules, and others come from tests that she is halfway through rewriting. She wants help with the style errors and wants the tests left alone.

Her repository has PR Steward turned on. PR Steward is the Claude Code agent that works on the GitHub pull requests you open, pushing commits for review feedback and attempting to fix failing checks and merge conflicts. To direct it on a single pull request, the author starts a comment on that pull request with `@claude` and says what they want. Priya opened this one, so she posts:

```text
@claude only fix the lint failures. I'm still working on the tests.
```

A comment suits her need because it covers this one pull request, while her claude.ai settings cover every pull request that she opens.